**Claude Desktop rejects the bootstrap sign-in callback because of its referrer**

*Login at our identity provider finishes, then the app refuses the callback over the referrer. How do I allow it?*

Check the Claude Desktop app log first, because it names the rejected host. Then add that hostname to `additionalRedirectReferrerHosts` in the `bootstrapOidc` object, the key that configures OpenID Connect sign-in to your bootstrap server. The app accepts the authorization URL's host as the referrer of the sign-in callback, and this field lists further hostnames it should also accept. The value is one string with hostnames separated by spaces:

```json
{
  "clientId": "YOUR_CLIENT_ID",
  "issuer": "https://idp.example.com",
  "scopes": "YOUR_SCOPES",
  "additionalRedirectReferrerHosts": "login.example.com sso.example.com"
}
```

In an MDM profile, write the object as one JSON string.